A ticket lands with the developer of a car-wash booking bot: "We're refreshing the encryption key's material on Friday. Schedule downtime and update Claude's settings." She opens the Claude Console looking for what to change.

Nothing there needs changing. With customer-managed encryption keys (CMEK), Claude keeps a record pointing to a key in your key management service (KMS). Rotation means new key material within that same key. You perform it in the KMS, on your own schedule, with no action in Claude and nothing to undo afterwards.

One precaution belongs on the ticket: keep earlier key versions enabled. Destroying key material leaves Anthropic unable to recover the data the key protects. She should also confirm that Friday's job rotates the existing key rather than creating a separate one, because a workspace can't switch to a different key.